The developer of a travel itinerary planner runs a coordinator agent that hands city research to several worker agents. She wants the coordinator to ask another model for a view on its overall plan, and her first thought is to add that model to the list of workers. She also wonders whether her simpler packing-list agent, which has no workers, could get the same help.

Claude Managed Agents (beta) covers both agents with the advisor, a model that the session's primary thread consults mid-turn for strategic guidance. It works with a roster of subagents and it works without one. It is never listed in `subagents.predefined_agents` or in `workflows.predefined_agents`, so her worker list stays as it is. She sets it as a separate member of each agent's `multiagent` block, whose type is `multiagent_20261001`:

```json
"advisor": {"type": "enabled", "model": "claude-opus-5-6"}
```